**Opening the allowlist settings page from an outside address**

With an IP allowlist enforced, people who manage the list may or may not be able to open its settings page, where that page is available, from an address outside the list. The Claude API's beta Get IP Allowlist endpoint reports which case applies: `listed_addresses_only` means a listed address is required, and `any_address` means there is no such requirement. API keys gain no exemption either way. The value is the `type` of the `admin_access` object, which is included when `enforcement` is `enabled`.